The prerequisites for Claude API Workload Identity Federation (WIF) on Kubernetes cover the cluster, its keys and your permissions. The API server needs `--service-account-issuer` configured. Most distributions set it by default, and kubeadm typically uses `https://kubernetes.default.svc.cluster.local`. Anthropic needs the JWKS (the issuer's key set), either from a public endpoint over HTTPS on port 443 or registered in `inline` mode. You need Claude Console permission to create service accounts, federation issuers and federation rules in your Anthropic organization.